**A 400 error after upgrading an executor that has an advisor**

Suppose an application on the Claude API uses the beta advisor tool with Claude Fable 5 as executor and Claude Opus 5.5 as advisor. The developer switches only the executor to `claude-fable-5-2`, and requests begin failing with a 400 error. The leftover advisor is the cause, and keeping Claude Fable 5 as advisor would fail the same way. Setting the advisor's `model` to `claude-fable-5-2` or `claude-mythos-5-2` fixes it. A Claude Mythos 5.2 executor needs one of those same two models as its advisor.